**Five shortcuts that weaken below-level social studies work**

A worksheet can look supportive and still remove the reasoning. It might boil complex causation down to one factor, an oversimplification that undermines the disciplinary thinking a standard calls for. It might phrase a question so the interpretation is given away, or have students slot supplied facts into a narrative's blanks. It might simplify the past through modern values with no scaffolding of historical context (presentism), or offer multiple-choice sourcing where the standard needs open analysis or argument. All five are listed as failure modes under rule R4 in the social studies reference of `k12-lesson-differentiation`, Anthropic's skill for tiering lessons.